Running a mod as the organization's own is one way to let its hooks run on events that Claude Code's built-in guard, `sec-default@builtin`, passes over for users' mods. A mod is a plugin that runs code inside Claude Code. The administrator changes managed settings to install it so that it counts as the organization's; its hooks on those events then run, while the guard stays loaded for every other mod. The mod turns on for everyone who receives those settings. If it's listed in `prependPlugins`, keep `sec-default@builtin` in that list.